Additional questions or comments about the code of conduct can be emailed to opensource-codeofconduct@amazon.com, and a Code of Conduct FAQ is available for more information. Both resources accompany the Amazon Open Source Code of Conduct. This is the code that the Bedrock edition of Anthropic's Prompt Engineering Interactive Tutorial has adopted, as its CONTRIBUTING.md file in the anthropics/courses GitHub repository states.